**Q: I keep seeing "Stagehand" in the Claude marketplace. What does it actually do?**

Stagehand is a plugin for Claude Code that adds browser automation. Once it is in place, you control a web browser by describing what you want in natural language. Its marketplace listing names three broad uses: automating web tasks, extracting data, and navigating websites. In practice you stay in your Claude Code conversation, ask for something like a summary of the top stories on a news site, and Claude drives the browser through the plugin to carry it out.